During a refactor of a subtitle-translation service, one code path starts sending the default effort value explicitly while another leaves the field out. A third path picks a different value for idiom-heavy scenes. Which of these can disturb cached prompts?

The field is `output_config.effort` in the Claude API, and prompt caching treats the cases differently. Sending the default explicitly is equivalent to omitting it, so the first two paths match and can alternate without counting as a change.

The third path is a real change. Changing `output_config.effort` can invalidate the messages cache, and on some models it invalidates the tool and system caches too. If the service translates a film as one long cached conversation, holding a single effort level throughout avoids this source of invalidation.